**Zoom Virtual Agent scenarios in the Zoom plugin: changing routing and keeping content current**

The anthropics/knowledge-work-plugins repository on GitHub contains a partner-built Zoom plugin, a Claude plugin for planning, building and debugging Zoom integrations. One of its skills covers Zoom Virtual Agent, and that skill's file `skills/virtual-agent/scenarios/high-level-scenarios.md` sketches five integration scenarios: website campaign entry, native mobile wrapper (Android/iOS), bot-to-agent escalation, URL navigation governance, and a knowledge-base sync pipeline. Two of them, the first and the last, deal with things that change after launch.

Website campaign entry concerns how a visitor first reaches the bot. The skill recommends placing the campaign embed snippet on the site and letting it control initial bot routing, so that routing can be managed without redeploying code. Where individual pages need their own behavior, the skill points to four methods: `show()`, `hide()`, `open()` and `close()`.

The knowledge-base sync pipeline concerns the content in the knowledge base. Here the skill distinguishes two kinds of content. Documentation that can be crawled should come in through web sync. Content held in an external content management system (CMS) should instead be synchronized through a custom API connector, which handles pull/push synchronization. The skill adds a rule about timing: re-run the sync on the cadence at which content is released.

The two scenarios treat change differently. Initial routing is handed to the campaign embed snippet so that it does not depend on a code deployment, while the knowledge base is tied to content releases and is refreshed by running the sync again.